**Q: I heard the Model Context Protocol got a new version in summer 2026. What actually came out?**

Anthropic's Claude changelog announced on July 28, 2026 that the fifth spec release of the Model Context Protocol (MCP) was live. The release brought three changes. The first was a stateless core, which moved MCP to a request/response model. The second was a versioned extensions framework, under which MCP Apps and Tasks now ship. The third was hardened authorization, aligned with production OAuth 2.0 and OIDC deployments. The changelog entry led with the hosting consequence in its headline: "MCP's fifth spec release lets servers run on serverless and edge infrastructure."